Most of Greta's experience with keys involves public and private pairs, so she assumes a Claude-based subtitle editor will need that kind when it runs on her company's own Google Cloud key.

Claude's customer-managed encryption keys (CMEK) call for a different type: a symmetric encrypt/decrypt key in Google Cloud KMS. On the command line, the flag that selects it is `--purpose=encryption`:

```bash
gcloud kms keys create <your-key-name> \
  --project=<your-project-id> \
  --location=<region> \
  --keyring=<your-keyring-name> \
  --purpose=encryption \
  --protection-level=hsm \
  --labels=anthropic-org-<ORGANIZATION_UUID>=true
```

If Greta uses the **Create key** form in the Google Cloud console, three fields describe the same type of key. **Purpose** is Symmetric encrypt/decrypt, **Algorithm** is Google symmetric key, and **Key material** is Generated key. In the command, `<ORGANIZATION_UUID>` stands for her Anthropic organization ID in lowercase, and the HSM protection level is the one Anthropic strongly recommends.